`srt-proxy`, the standalone HTTP proxy of Anthropic's Sandbox Runtime (srt), asks a separate process called the decider about each request, and it never sends one the decider could not read. Four limits apply, with sizes counted in UTF-8 bytes:

| Item | Limit |
| --- | --- |
| Header values (Host apart; a name with no value counts as one) | 190 |
| Header names and values | 64 KiB |
| `host`, `hostHeader`, `sni`, `path`, each | 8 KiB |
| The whole `req` frame | 1 MiB |

A request past any limit is answered 400 with `X-Deny-Reason: bad_request`, and the decider is not asked.